Before anything leaves the build machine, a shipbuilder's tooling engineer wants a local check that catches oversized plugin bundles full of parts manuals. She needs the exact ceilings.

The Claude Enterprise Plugins API enforces these limits when a plugin or a version is created:

| Item | Limit |
| --- | --- |
| Request body | 200 MB |
| Uncompressed files, in total | 200 MB |
| Files | 5,000 (Anthropic can raise this) |
| Path depth | 12 levels |
| Path length | 472 characters |
| File name length | 255 characters |

Depth counts the file name and any top-level folder that wraps the archive, and path length counts that wrapping folder too. Her check should measure the unpacked size as well as the archive, since a small ZIP can expand past 200 MB. An oversized request body returns `413` with the error type `request_too_large`, while breaking the other limits returns `400`.